**Sign in with Amplitude**, the button that an admin clicks while adding Claude Tag's Amplitude connector on the sign-in route, opens a separate sign-in window. A browser that blocks pop-ups can stop that window from appearing. In that case, the admin allows pop-ups for claude.ai and clicks the button again, then signs in as the dedicated Amplitude user and approves access.